**What governs the changes Claude makes to a Millentic setup**

When Claude creates or edits something such as a dashboard, form or report, a team may ask what limits the change and whether earlier states are recorded. Account permissions apply to each change, and a full revision history is kept for resources. Both claims come from the Claude marketplace listing for the Millentic connector, the link between Claude and a company's Millentic account.